The baseline in the measured search for Claude API latency is the workload's current setup, and it appears in every pass. A pass runs a set of configurations (each one a choice of model, effort and thinking) over the same tasks, interleaved with one another and with the baseline. When a pass covers the whole eval, apart from any tasks that were set aside, it is a full pass.